The invention-intake skill in Anthropic's ip-legal plugin (claude-for-legal repository) marks an invention 🔴 "likely barred" in two situations. One is a public disclosure, sale or offer for sale in the US more than 12 months ago, because the 35 U.S.C. § 102(b) one-year grace period has run. The other is any public disclosure, anywhere, before filing, because the EU, China, Japan and most countries outside the US apply an absolute novelty bar. The skill calls the second potentially fatal if the business cares about foreign rights, even when the US is still open.